**Q: On the Claude API, does the advisor support fewer models in Managed Agents than in the Messages API?**

The lists match. The advisor tool, which lets an executor model consult a higher-intelligence model mid-generation, is in beta on both APIs for:

- Claude Fable 5.2, 5.1 and 5
- Claude Mythos 5.2, 5.1, 5 and Mythos Preview
- Claude Opus 5.6, 5.5, 5, 4.8, 4.7 and 4.6
- Claude Sonnet 5.6, 5.5, 5 and 4.6
- Claude Haiku 5.5 and 4.5

Appearing here doesn't make any two models compatible. Each executor accepts its own set of advisors; Claude Haiku 4.5, for instance, cannot advise a Haiku 4.5 executor.